Seamless, the Claude marketplace plugin with the tagline "Find leads and automate outreach", names three tools for lists: `create_list`, `delete_list` and `get_lists`. It names two more for saved searches, `create_saved_search` and `delete_saved_search`. A further tool, `get_my_companies`, appears on the same claude.com listing, which describes Seamless.ai as connecting prospecting, outreach, and campaign management for B2B companies.